September 18, 2026, 00:00 UTC is the workspace creation cutoff that affects where prompts and outputs may be handled. If a workspace predates that moment, Anthropic might process and store its content somewhere other than AWS. Otherwise the general rule holds: Anthropic does the processing and storage using AWS infrastructure. This applies to customer content on Claude Platform on AWS.